A freelancer is automating sign-up forms for a local sports league. He wants to see which keyboard, form, upload and scripting actions can be adjusted, and he already knows he has no use for the scripting one.

The browser toolset in the Claude Messages API, a single `tools` entry with `type: "browser_toolset_20260801"`, includes the members `type`, `key`, `hold_key`, `form_input`, `file_upload`, `javascript_exec` and `wait`. Members are the parts of the browser tool family, and each is configurable under a key of the same name in `configs`. Turning off the one he doesn't want looks like this:

```json
{"type": "browser_toolset_20260801", "configs": {"javascript_exec": {"enabled": false}}}
```

That removes `javascript_exec` from the schema served to the model. The remaining members have no key here, so each follows its own per-member default.